**Q: To stop an MCP task with `notifications/cancelled`, I point it at the task ID, correct?**

Not in SEP-1686, the Model Context Protocol tasks proposal created 2025-10-20. There, `notifications/cancelled` targets the original request ID, meaning the ID of the request that was augmented with task metadata. The task associated with that request then moves to `cancelled` status.

The proposal gives this as one reason for announcing tasks with the `notifications/tasks/created` notification instead of a synchronous response: the target of a cancellation stays clear, and request cancellation remains separate from task lifecycle management. SEP-1686 is preserved as a historical record of the experimental tasks feature in the `2025-11-25` specification, so check the current specification for how cancellation works now.